`current-audio-change` fires in the Zoom Video SDK for Web when local audio state changes. Its `action` is `join` (joined audio by computer or phone), `leave` (left audio), `muted` or `unmuted`. Two fields are optional: `type`, which is `'computer'` or `'phone'`, and `source`, which is a `MutedSource` or `LeaveAudioSource` value.

```typescript
client.on('current-audio-change', (payload: {
  action: 'join' | 'leave' | 'muted' | 'unmuted';
  type?: 'computer' | 'phone';
  source?: MutedSource | LeaveAudioSource;
}) => {});
```